Field technicians at an elevator service company paste controller error logs into claude.ai and ask what went wrong. A developer assembling a troubleshooting library from these chats searches each message's text and finds the question, but the log attached with it is nowhere in sight.

The place to look is the message's `files` array. The Compliance API's Get chat messages endpoint lists text attachments such as pasted text there, next to the PDFs, images, spreadsheets and documents that the user attached, all as claude.ai stored them. The library builder should loop over `files` on each user message, allow for a `null` value, and pass each entry's `id` to the content endpoint for `files` to download it.

Access requires a Claude Enterprise organization and a Compliance Access Key with the `read:compliance_user_data` scope; Admin API keys receive 403 Forbidden.